An administrator at a company that makes museum audio guides has a Google Cloud KMS key ready for Claude. She opens the Data retention page in the Claude Console and finds nowhere to register it.

On Claude Platform, customer-managed encryption keys (CMEK) are keys from your own cloud account that protect a workspace's data. They are added in the **Encryption keys** section of the Data retention page, at `https://platform.claude.com/data-controls/retention#encryption-keys`.

When that section isn't there, select **Organization** from the dropdown menu at the top of the page. The same dropdown is used later to pick the workspace that the key is attached to.

The setup also has prerequisites: CMEK has to be turned on for the organization, and she has to be an Organization Admin. With the section showing, **Add key** starts the registration.